**Finding which Claude models a Bedrock region offers**

A backend engineer is moving a summarization service to another AWS region. He has been copying model identifiers from an old chat message and does not know whether those models are offered in the new location.

The AWS CLI can list the Anthropic models available on Bedrock in a given region. The command recorded in the evaluation of the Claude Cookbook's Retrieval Augmented Generation guide (July 2, 2024) is `aws bedrock list-foundation-models`. The `--region` option selects the region, and `--by-provider anthropic` restricts the list to Anthropic's models:

```
aws bedrock list-foundation-models --region us-west-2 --by-provider anthropic
```

Adding a query parameter to this command returns the model IDs. The engineer replaces the example `us-west-2` with his target region. Using Claude through the Bedrock API requires a configured AWS CLI and a Bedrock SDK, which differs from the account and API key setup of Anthropic's direct API.